A food delivery company logs timestamps by hand around each Claude call to find slow chatbot replies. Its engineers want those calls to show up as proper traces. Part of the traffic goes through Google Cloud Vertex AI and part through Claude Platform on AWS.

OpenTelemetry tracing fits, and it comes in two forms. SDK spans are emitted inside the application by the SDKs. They are in beta on all five platforms: the first-party Claude API, Claude Platform on AWS, Amazon Bedrock, Vertex AI and Microsoft Foundry. API spans, which use destinations, cover the Messages API and Managed Agents, and are in beta only on the Claude API and Claude Platform on AWS.

The Vertex AI traffic can therefore use SDK spans alone. Destinations are added through the Admin API or the Console; on Claude Platform on AWS, that means Amazon's gateway with SigV4 and IAM, or the Console.